A team lead at a small software agency is taking over a Zoom integration from a colleague who left, and she wants a short list of the ways such projects usually break before she promises the client a delivery date.

The partner-built Zoom plugin in Anthropic's knowledge-work-plugins GitHub repository has such a list. The plugin is a Claude plugin for planning, building and debugging Zoom integrations, and its Rivet SDK skill, `rivet-sdk`, includes a troubleshooting guide titled "Rivet Common Issues". The guide gives symptoms and checks for five problems:

1. Webhooks never reach handlers.
2. OAuth install or callback fails.
3. Multi-module runtime conflicts.
4. API-only mode confusion.
5. Sample parity mismatches.

She can match what she sees against each symptom and then work through that problem's checks. The file is at `partner-built/zoom-plugin/skills/rivet-sdk/troubleshooting/common-issues.md`.